**Decision Guide: When to Combine Agent Patterns**

These questions follow the advice in Anthropic's Building Effective AI Agents guide on moving from one agent architecture pattern to a hybrid, which is a strategic combination of several patterns.

**Is the initial recommendation final?**
No. The guide's decision framework matches a use case to single agents, sequential workflows, parallel workflows or multi-agent systems, and the guide describes those matches as clear starting points. It notes that production systems often grow into hybrids, and it holds that knowing the combinations supports systematic scaling and keeps a team out of architectural dead ends.

**Must a team stay within the simple patterns?**
The guide says it need not: "you are not bound by the simple architecture patterns."

**What condition applies before combining them?**
Business needs have to justify the added complexity. When they do, the guide says, strategic combination can unlock capabilities that single approaches cannot achieve.

**What suits a workload of routine tasks with edge cases?**
The matching hybrid is "single agents with multi-agent escalation." Simple agents take the routine tasks, and when they run into an edge case they automatically trigger a sophisticated multi-agent system. According to the guide, this arrangement optimizes costs and still preserves capability for complex scenarios.

**How large is the cost gap?**
The guide estimates that multi-agent systems use roughly 10-15x more tokens than single agents, and it advises doing the math on expected volume before committing to complex architectures.